**Can a teammate say "yes" to a permission prompt for me?**

*I run a Claude Code agent team and step away a lot. If one teammate gets stuck on a permission prompt, could another agent, or my other session, message it an approval?*

No. Agents in Claude Code talk through the `SendMessage` tool, and a message sent that way cannot stand in for your answer to a permission prompt. The rule covers teammates in an agent team and your other Claude Code sessions alike. You respond yourself, wherever the prompt shows up: in the lead session (the one coordinating the team) or in a split-pane teammate's own pane. Agent teams are experimental and off by default; `CLAUDE_CODE_EXPERIMENTAL_AGENT_TEAMS=1` in settings.json or your environment turns them on.